INC-2005, a fictional incident thread used as a test fixture in Anthropic's On-Call Kit, closes with a recorded lesson. After the over-matching skip-filter change is reverted and the executed-test count recovers, the engineer resolving the incident writes: "a green pipeline with a shrinking executed-test set is a coverage incident, not a quiet day." The executed-test set here means the tests that actually ran in CI, which had shrunk while every pipeline still passed.